**Q: I assumed that checking `is_error` on the result message was all the error handling I needed with Claude Agent SDK structured outputs. So why did my script still crash with an exception?**

Checking the message isn't enough. A single-shot `query()` call first yields the error result and then throws in TypeScript, or raises in Python. One such error result is `error_max_structured_output_retries`. Wrap the whole message loop in `try`/`catch` (TypeScript) or `try`/`except` (Python) so that the exception is caught:

```python
from claude_agent_sdk import query, ClaudeAgentOptions, ResultMessage

schema = {"type": "object", "properties": {"company_name": {"type": "string"}}}

async def main():
    try:
        async for message in query(
            prompt="Research Anthropic and provide key company information",
            options=ClaudeAgentOptions(
                output_format={"type": "json_schema", "schema": schema}
            ),
        ):
            if (
                isinstance(message, ResultMessage)
                and not message.is_error
                and message.structured_output
            ):
                print(message.structured_output)
    except Exception as error:
        print(f"Session ended with an error: {error}")
```

Keep the `is_error` check as well, so that you read data only from a successful result.